Keeping settings identical across calls is simple when one function sends them all. In Anthropic's Python example, the first request to `claude-opus-5-5` and every retry on `claude-opus-4-8` pass through a `send` helper that sets `max_tokens=1024`, top-level `cache_control={"type": "ephemeral"}` and `betas=["fallback-credit-2026-07-01"]`. The retries after a refusal are `(messages, token)` pairs, tried in order:

```python
numbered = enumerate(attempts, start=1)
for index, (retry_messages, retry_token) in numbered:
    try:
        response = send("claude-opus-4-8", retry_messages, retry_token)
        break
    except anthropic.BadRequestError:
        if index == len(attempts):
            raise
```

Success stops the loop, and a final 400 error propagates. This is the recovery pattern for fallback credit, a Claude Platform beta.